The Model Context Protocol (MCP) project policies are standing rules that bind everyone who takes part in the MCP project. They apply in meetings, on Discord, and in every repository under the `modelcontextprotocol` GitHub organization. The policies cover conduct, antitrust, licensing, AI-assisted contributions, vulnerability reporting, EU Cyber Resilience Act stewardship, and communication and records. Group Leads and Facilitators link the policy list from meeting agendas.